The `thinking` and `output_config` arguments belong in a Python SDK cache pre-warm because both settings are rendered into the prompt. This call on an SDK `client` writes `SYSTEM_PROMPT` to the Claude prompt cache for Claude Opus 5.6 without generating output:

```python
client.messages.create(
    model="claude-opus-5-6",
    max_tokens=0,
    thinking={"type": "adaptive"},
    output_config={"effort": "high"},
    system=[{
        "type": "text",
        "text": SYSTEM_PROMPT,
        "cache_control": {"type": "ephemeral"},
    }],
    messages=[{"role": "user", "content": "warmup"}],
)
```

Adaptive thinking and `"high"` effort are example values. Replace them with whatever real traffic sends, because a mismatch can write an entry that real requests never hit.